An indie filmmaker's festival submission tracker is being built on Claude Managed Agents. The developer has blocked out an afternoon to give the agent internet access, and the interface mockup already has a slider labeled "lookups allowed" and a column for source references.

No setup afternoon is needed: Managed Agents include web search in the agent toolset by default. This differs from the Messages API, where the developer adds a `web_search` tool to the request's `tools`.

The mockup does need another look. Web search in Managed Agents comes without `max_uses` (the cap on searches in a turn), `citations` or `cache_control`, so the slider and the column can't be built on those. On the Messages API, the cap is set on the tool entry:

```json
{"type": "web_search_20250305", "name": "web_search", "max_uses": 5}
```